**Not available**, the availability value that hides a plugin in a Claude Team or Enterprise organization, doesn't protect a plugin that sits inside another plugin's folder. Members who can see the outer plugin can read the inner plugin's files anyway. Claude can also load the inner plugin's skills along with the outer plugin, for example when a `skills` path in the outer plugin's `plugin.json` covers them. A plugin you want hidden should be kept out of every other plugin's folder.